A user turn for Claude is an ordinary hash in Ruby: `{role: "user", content: "..."}`. The Anthropic Ruby SDK takes an array of such hashes under the `messages:` keyword, alongside `max_tokens: 1000` and the `claude-opus-5-6` model constant `Anthropic::Model::CLAUDE_OPUS_5_6`. All three keywords go to the Messages API in a single method call on a client made by `Anthropic::Client.new`. That method is `client.messages.create`.

```ruby
client = Anthropic::Client.new
message = client.messages.create(
  model: Anthropic::Model::CLAUDE_OPUS_5_6,
  max_tokens: 1000,
  messages: [
    {role: "user", content: "List four uses for a spreadsheet pivot table."}
  ]
)
```